**Update marketplace** is an option on the **Marketplaces** tab of Claude Code's `/plugin` panel, available after you select a marketplace. It does three things: refreshes that marketplace's listing, updates the plugins you installed from it, and reports any plugin it left for you to update yourself. It covers one marketplace, and Claude Code has no command that updates every plugin at once.